**Q: I've been a developer for fifteen years, and docs always get written after the real work is done. If AI writes the code, where does our team's know-how live?**

In versioned, machine-readable files. In the Build stage of the AI-native software development lifecycle (SDLC) from Claude Academy's playbook, AI generates both the tests and the code, and institutional knowledge is maintained as `CLAUDE.md` files and skills. The pattern you know is the traditional SDLC, where people handwrite tests and code and the documentation follows the main development. Two Build plays deal with this knowledge directly, "The CLAUDE.md" and "Skills as institutional knowledge," and neither one has prerequisites, so either can be adopted first.